A temporary server problem can interrupt Claude's on-demand compaction (beta header `compact-2026-09-04`) while the API writes a summary block or reads one you returned. Retrying is the fix, and the signal is a 529 `overloaded_error` whose `error.details.error_code` is `compaction_unavailable`. The 400 errors need a changed request instead, and their message usually names what to remove or resend. Error handling can't depend on a code always being present: parameter mistakes give just the message, while only some 400s add a code with the `compaction_` prefix.